After a planning meeting, a risk analyst has notes on a new supplier, a newly identified risk and a safeguard the team agreed to adopt. She wonders whether she can enter these new records through Claude or whether the connection only reads what already exists.

The Drata plugin in the Claude marketplace includes four tools for creating records:

- Drata_createControl
- Drata_createEvidence
- Drata_createRisk
- Drata_createVendor

Going by the names, her supplier matches Drata_createVendor, her risk matches Drata_createRisk, and the safeguard matches Drata_createControl. Drata_createEvidence is the fourth, for evidence. These are the only create tools among the 24 on the listing, so policies, personnel and devices have no create tool there. According to the listing, Drata's MCP (Model Context Protocol) server does its work directly inside the Drata platform.